**Six recipes, all in different formats. How do I make Claude give them one consistent look?**

Upload the recipes to Claude together and state that they should match, with wording such as "use the same template, typography, and color scheme across all of these." Claude then applies consistent formatting to the batch.

Different starting formats are fine, since Claude can apply one design, layout and structure across documents so that they look like they belong together. For a family cookbook, ask it to match the first recipe's layout, typography and color palette exactly, and to create a table of contents page too.

The same approach works for product sheets, team profiles or any collection where visual consistency matters.